No uploading, no downloading and no copying things into a chat window: those three steps drop out when Claude can reach the files on a computer itself. Anthropic's Claude Cowork product guide says that Cowork both reads files and writes files directly on the user's own machine. The guide calls this capability local file access and lists it among Claude Cowork's key capabilities.